**How do I make sure Kubernetes has quit serving the old cert? Replacing the CA of our supplied server certificate, Claude Enterprise MCP tunnel on Helm.**

Restart the deployment and confirm that the old pods are gone. After deploying the certificate from the new certificate authority (CA), run this in each cluster:

```bash
kubectl -n mcp-tunnel rollout restart deployment/mcp-tunnel
```

Let the rollout end, then list the pods:

```bash
kubectl -n mcp-tunnel get pods -l app.kubernetes.io/component=gateway
```

Keep waiting until that list shows no old pod. Both conditions must hold: the rollout has ended, and no old pod remains. These commands use the install name `mcp-tunnel`. Once each install serves the new certificate, test the tunnel with a tool call before anyone revokes the old CA.